# How the Claude Office add-in finds a model at sign-in

When Claude for M365 connects through an LLM gateway, the add-in has to learn which Claude models it can use. The method depends on `gateway_api_format`, the manifest setting that names the API format the gateway speaks.

## Gateways using `anthropic`

The add-in calls `GET /v1/models` at sign-in and repeats the call each time the pane loads. Claude for Outlook narrows the result and offers only those listed models that it supports. The add-in also sends test requests to listed models. Problems at sign-in lead to these outcomes:

| What the gateway does | What the user sees |
| - | - |
| Returns a list with no Claude models | Usually a prompt for a model ID |
| Refuses test requests to the listed models, or doesn't answer them | Usually a prompt for a model ID |
| Fails a test request for an account-wide reason (such as a 401 status, a budget limit or a server error), and no listed model works | Sign-in stops with an error |
| Fails the `GET /v1/models` request itself | Sign-in stops with an error, and no model ID can be entered |

The first and last rows are easy to confuse. A successful response that contains no Claude models usually leaves the user a way forward by typing an ID. A failed call to the endpoint removes that option.

## Gateways using `bedrock` or `vertex`

These two formats skip `GET /v1/models`. The add-in works from a built-in model list and sends test requests until one model responds.